Claude Fable 5 is better than Claude Opus 4.8 at navigating ambiguity. In practice, a developer can hand Claude Fable 5 a complex, multithreaded request, one with several strands to deal with, and ask it to work out the next steps. The model performs well under those conditions.